**Changing how Claude writes without starting over**

Aisha teaches programming at a community college. She has spent an hour building a demo app in Claude Code and now wants the responses written differently for her class. Her habit has been to quit, change the setting and start a new session, losing the thread.

She can switch output styles mid-session instead, using any of three controls: the `/output-style` command, `/config`, or the `outputStyle` setting. The new style applies starting with her next message.

The switch also keeps the prompt cache, which lets the API reuse the unchanged start of a request. Claude Code delivers the new style's instructions as a message in the conversation, so that next request still reads the system prompt and the earlier conversation from the cache.